October 13, 2026 is the date on which Microsoft ended support for Office 2021 and Office LTSC 2021. Anyone running a perpetual or volume-licensed edition of Outlook 2021 or 2024, Office LTSC included, should also know that Anthropic has not tested its Outlook add-in, Claude for Outlook, with those editions. On Windows, the clients that it runs on are new and classic Outlook with a Microsoft 365 subscription.